**The stream stalls for seconds, then a `thinking` block shows up before the tool call. Normal?**

Yes. Several seconds of silence ahead of a progress update is expected. On supported models such as Claude Fable 5.2, an update (beta, a short note between tool calls) streams as `thinking_delta` events and then a `signature_delta`, all before the tool call's block opens.

With `display: "updates"` and the `thinking-display-updates-2026-08-18` beta, the block starts empty, so classify it as an update once a delta carries text:

```sse
event: content_block_start
data: {"type":"content_block_start","index":1,"content_block":{"type":"thinking","thinking":"","signature":""}}

event: content_block_delta
data: {"type":"content_block_delta","index":1,"delta":{"type":"thinking_delta","thinking":"Tokens in auth.py last an hour. Checking whether session.py refreshes them."}}

event: content_block_delta
data: {"type":"content_block_delta","index":1,"delta":{"type":"signature_delta","signature":"Es8CCkYICxIM..."}}

event: content_block_stop
data: {"type":"content_block_stop","index":1}

event: content_block_start
data: {"type":"content_block_start","index":2,"content_block":{"type":"tool_use","id":"toolu_01A09q90qw90lq917835lq9","name":"read_file","input":{}}}
```